**Dictation recordings: stored or not?**

*Q: Claude Pro, mobile app, dictation. Recording kept?*

A: No. On Anthropic's consumer products, which include Claude Free, Pro and Max, the audio recording is deleted once your speech has been converted to text. Dictation is the mobile feature that turns a spoken prompt into a written one, and the audio goes away after that conversion.

The words themselves are a different matter. The text of your chat is retained in accordance with Anthropic's retention periods, so deleting the audio does not remove what you said from the chat. Commercial products such as Claude for Work and the Anthropic API are addressed separately from this consumer policy.